# Troubleshooting: a Claude Agent SDK run ends with `error_max_turns`

**Applies to:** the Claude Agent SDK for Python and TypeScript, when the `max_turns` / `maxTurns` option is set.

**Symptom.** The agent stops without a final text answer, and the `ResultMessage` that ends the run has the subtype `error_max_turns`.

**Cause.** The option caps how many turns the agent loop may take, and the run used them up before Claude could reply. A turn is a single pass through the loop: Claude produces output, and if that output includes tool calls, the SDK executes them and returns the results to Claude automatically. The text-only response at the end also counts as a turn, so a cap that covers only the tool-calling turns is one too low.

**How to check.** List the turns that the task needs. A session that fixes failing tests can look like this:

1. Run the tests.
2. Read the source file and the test file.
3. Edit the code and re-run the tests.
4. Reply with text and no tool calls.

With `max_turns=2`, this session stops after the files are read, before the edit step, so the bug stays unfixed. With a cap of 3, the edit and the test run happen, but no turn is left for the answer, and the result is `error_max_turns`.

**Fix.** Count each turn that has tool calls and add one for the final response. The session above needs 4. Count passes through the loop, not individual calls, because several tool calls can share one turn. With enough turns, the run ends normally: a final `AssistantMessage` with the text, followed by a `ResultMessage` with the final text, token usage, cost, and session ID.